A fitness app uses Claude Sonnet 5.6 to build training plans, including paces and weekly mileage worked out over several steps. Replies felt slow, so the developer appended `Answer directly without deliberating.` to each user message. Afterward some mileage totals stopped adding up.

Adaptive thinking on Claude Platform lets Claude determine per request whether to reason, and prompt wording can push it toward less. On Claude Sonnet 5.6 (`claude-sonnet-5-6`), however, asking for a direct answer can cause mistakes in multistep calculations, which is the kind of work these plans involve.

That model has its own route to less thinking. The developer should drop the direct-answer sentence and start the conversation with the system prompt text given in the Claude Sonnet 5.6 prompting guide. The text goes in at the beginning of the conversation, in the system prompt.